Suppose a tool use request that streams to Claude Models on Google Cloud (Anthropic managed) comes back with HTTP 400. Check whether it includes `eager_input_streaming`. If that field caused the error, take it out and try again without it. The feature the field belongs to, fine-grained tool streaming, is still listed as generally available on this Anthropic-operated platform, with the 400 as its one noted exception.